Halting an ultrareview midway yields no results at all, since Claude Code archives the cloud session without handing back partial findings. Ultrareview is the background cloud code review, in research preview, that `/code-review ultra` starts. To stop one anyway, to check which reviews are still running or already complete, or to look at the details of a single review, use this command in the Claude Code session:

```text
/tasks
```